**Q: Got a `ConversionError` from the `anthropic` gem. What is it, and what other non-HTTP errors exist?**

In the Anthropic Ruby SDK, `ConversionError` comes from a typed reader whose value didn't fit the model. Its message points you at `Model[:field]` to get the raw value, and `cause` holds the underlying error. `ConfigurationError` covers the credentials and config layer. Where a family of failures deserves its own type, a feature-specific subclass is defined next to its feature. Examples are `Credentials::WorkloadIdentityError`, `APIResponse::ConsumedBodyError` and the session accumulator's `AccumulationError`. Each of these derives from `Anthropic::Errors::Error`.